**One auth script for several connectors**

Owen maintains two nearly identical scripts for his engineering firm's Claude Desktop on 3P (third-party) deployment, one printing a Brave key and one printing an Exa key. He would like to ship a single file.

A `headersHelper` script in `managedMcpServers`, which prints auth headers as JSON, normally runs with the environment variable `CLAUDE_CODE_MCP_SERVER_NAME` set to the entry's `name`. One script can therefore serve several servers by branching on it:

```sh
#!/bin/sh
case "$CLAUDE_CODE_MCP_SERVER_NAME" in
  brave-search) printf '{"X-Subscription-Token":"%s"}' "$(cat /opt/eng/keys/brave)" ;;
  exa-search)   printf '{"x-api-key":"%s"}' "$(cat /opt/eng/keys/exa)" ;;
  *) exit 1 ;;
esac
```

Owen's script follows three precautions. It puts the variable in double quotes, it compares the value with the names it expects, and it never passes the variable to another command. Both entries then point `headersHelper` at this file.